**Q: Where does data-consolidate in Claude for Manufacturing learn how our machine classes map to work centers, and what happens if we never set that up?**

It reads the map from the `### Machining data` section of the `## Plant context` block, which the plugin's `onboarding` skill writes. That is where the data-consolidate skill finds the machine class to work center and cell map, the time units, and anything else it reads about machining.

If `### Machining data` is absent, the run does not stop. The skill tells Claude to say so once and carry on without it, so you hear about the gap a single time while the consolidation of exports and connector data continues.